Go module downloads and Cloud Storage signed URLs can fail on hosts that a Google Cloud connection covers in Claude Tag's federated agent access (current behavior, may change). If the connection isn't needed for Cloud Storage, both kinds of download can be restored. Limit the connection's **Allowed hosts** to the other Google hosts that Claude uses, leaving the Cloud Storage host out, and then separately allow that host without a credential. The host in question is `storage.googleapis.com`.